How well an organization keeps its people can be measured by an overall attrition rate (voluntary plus involuntary), by a separate regrettable attrition rate, by average tenure and by indicators of flight risk. Those four measures form the Retention group of key metrics in people-report, the HR reporting skill of the human-resources plugin that Anthropic publishes in its knowledge-work-plugins GitHub repository.